**When code that looks dead serves a subclass**

A Python subclass may legally override `dump_value` so that it returns an array, and in toml 0.10.2 a flatten loop consumes such a result. Deleting the loop forecloses that case. The scratch-baseline TypeScript port (Translation B) deleted it, while the rulebook-guided port (Translation A) kept it line for line. This is why the run1-toml difference report, from the first dogfood run of Anthropic's code-migration-kit-with-claude-code, ruled "rulebook right" in row 10, which concerns `TomlArraySeparatorEncoder.dump_list` at py:257-265 of `encoder.py`.